Tomas is about to put a homemade Google Cloud key behind his gardening-advice app on Claude Platform. He has a busy workspace full of older data, and he assumes the new key will cover everything already stored in it.

It won't. With customer-managed encryption keys (CMEK) and Google Cloud KMS, where the customer supplies the key that Anthropic uses, existing data stays under Anthropic's key. For that reason the recommended target on Claude Platform is a new workspace. New or old, the workspace must be one that retains data.

The choice deserves care, because attaching a key to a workspace can't be undone: Tomas couldn't remove the key or swap in another one later.

A colleague doing the same setup on Claude Enterprise has a different check to make. Some features turn off or change there when CMEK is used, and she should learn which ones before starting.